"Retained according to standard policy" is the rule that applies to Skill data on Claude Platform. A developer checking which features are eligible for zero data retention, or ZDR, should therefore count this one out, even though its release status is stable. The feature concerned is the one that extends Claude with modular packages of instructions, metadata and optional scripts or templates: Agent Skills.